The runbook for a ferry line's timetable assistant says, "If we lock ourselves out, an admin fixes it from home." Nobody has checked whether that is true.

While the organization's IP allowlist is on, a read through the Admin API (beta, header `admin-ip-allowlist-2026-10-22`) answers it. The field `enforcement.admin_access.type` shows where the people who manage the list, such as admins or owners, can open the settings page:

```json
"enforcement": {
  "type": "enabled",
  "admin_access": { "type": "any_address" }
}
```

With `any_address`, they can open it from anywhere, if the page is available to the organization. Test that from outside the list before relying on it. With `listed_addresses_only`, only an address on the list works, so home is out unless it is listed.

The runbook needs two more lines. A credential that can replace the list can fix it from an address still on it. If neither route works, contact Anthropic support at https://support.claude.com.